Suppose a C# program sends a message to the Claude API and gets back 429 Too Many Requests. With default settings, the Anthropic C# SDK tries again by itself, and it can do so a second time. The same treatment goes to a 408 Request Timeout, a 409 Conflict, a 5xx server error, a connection error and a timeout. Counting the first call, that is up to three attempts in all. This behavior is the SDK's built-in retry handling, whose default is up to two retries.